**Which message ID to reuse after an empty summary**

A car dealership's service-scheduling bot hits its token trigger on a continue request and receives a `compaction` block with `content` set to `null`. The developer wants to try again but isn't sure whether to point at the new response.

The bot runs threshold compaction (beta `compact-2026-01-12`) on a Claude API message thread (beta `message-threads-2026-08-12`). Nothing from the request that reached the trigger was stored, so the retry is the identical request with the same `previous_message_id` as before. Continuing from the new response's `id` returns a 404 error.

The retry makes another summary call, which might fail again, for example when the request has `tools`. If `stop_reason` was `"refusal"`, the same request might be refused again. Two other options are then preferred: sending the full conversation without `thread`, or writing a summary yourself, provided no async tool call is running.